To present a recommended allocation to a prospective client, a proposal can use a four-column table headed Asset Class, Allocation, Vehicle and Rationale:

```
| Asset Class | Allocation | Vehicle | Rationale |
|---|---|---|---|
| | | | |
```

The accompanying text explains the reasoning, links the mix to the prospect's goals and risk tolerance, names the vehicles (ETFs, mutual funds, individual securities or alternatives) and covers tax-aware methods, namely asset location and tax-loss harvesting. This is "Proposed Investment Strategy" as specified by the investment-proposal skill in Anthropic's GitHub repository anthropics/financial-services.